What context editing does, in short: it selectively clears specific content from a conversation's history as that history gets longer. This beta Claude API feature puts fine-grained, runtime control over Claude's input in the developer's hands. Lower cost and staying within limits are two benefits. A third is focus. Context is a finite resource whose returns diminish, and irrelevant material degrades how well the model focuses, so clearing it is a way of curating what Claude receives.